**Human oversight of a desktop agent is code you write**

Putting a person between Claude and the mouse takes work on your side. Nothing in the Python or TypeScript SDK's computer toolset (beta) questions a user, so a driver built without an approval function executes each call that arrives, clicks included. Such a driver can be constructed only when `type`, `key` and `hold_key` are unimplemented or turned off through `configs`. To get oversight, ask the person from inside a function and pass it to the driver's constructor as `confirm`; the SDK then runs exactly the calls that this function approves.